# `tools` and `skills` compared: the same path syntax, different meanings

In an agent file for `ant apply` (`ant` CLI 1.30.0 or later), both lists accept paths and globs:

```markdown
---
name: Code reviewer
model: claude-opus-5-6
tools:
  - type: agent_toolset_20260401
    configs:
      - name: web_search
        enabled: false
      - name: web_fetch
        enabled: false
  - ./tools/*.json
skills:
  - ../skills/*
  - {type: anthropic, skill_id: xlsx}
---

You review pull requests for correctness, security, and readability.
```

| | Under `tools` | Under `skills` |
|---|---|---|
| A path names | A YAML or JSON file, not a resource | A skill directory in the project |
| Result | The file's tool or list of tools is inserted at that position | The skill is referenced |
| Special handling | A file that would also be read as an agent is refused | Non-skill glob matches, such as a README, are skipped |
| No match | Error | Error |

Because of that refusal, tool files go in a subdirectory. With the agent in `agents/`, the glob `./tools/*.json` picks up `agents/tools/get_ci_status.json`:

```json
{"type": "custom", "name": "get_ci_status", "description": "Get the CI status of a pull request", "input_schema": {"type": "object", "properties": {"pull_request": {"type": "integer"}}, "required": ["pull_request"]}}
```

Inline tools, like the toolset entry that disables `web_search` and `web_fetch`, can stand in the same list as file-based ones.

The `skills` list takes further forms. A `skill_...` ID points at a skill that the project's files don't manage. A URL shaped like `https://github.com/<owner>/<repo>/tree/<branch>/<dir>`, for instance a directory in Anthropic's open-source `anthropics/skills` repository, makes `ant apply` download and upload that directory. It stays pinned to the resolved commit until a run with `--upgrade`, and a private repository needs `GITHUB_TOKEN`. Any other value, like the `xlsx` object above, reaches the API unchanged.